A company runs a community forum assistant and a writing app in separate Anthropic workspaces. Its moderation team wants an internal dashboard that pulls up a flagged message no matter which product it came from.

The dashboard needs the `flagged_messages:read` OAuth scope on a Workload Identity Federation rule, the rule that determines what a token minted from an identity provider's JWT may call. This scope grants the Safety Cases API endpoint that reads a flagged message from any workspace in the organization.

Three requirements apply to a rule with this scope. Its service account needs the `admin` organization role. An organization admin must create it in the Claude Console. Afterward, only an organization admin can edit it or change its issuer's signing keys. The developer therefore asks an organization admin to set up the rule in the Console.